Anthropic's docx skill starts from the fact that a `.docx` file is a ZIP archive of XML files, and it picks one of three approaches depending on the task. A new document is created by writing a script with the `docx` npm package, also called docx-js. An existing document is edited by unpacking it, changing `word/document.xml` and zipping it again, since docx-js cannot open existing files. Content is read by converting the file to Markdown:

```bash
pandoc -t markdown file.docx
```